**Troubleshooting: the Python MCP tutorial client hangs or reports an error**

*Applies to:* `client.py`, the command-line chatbot from the Model Context Protocol (MCP) Python tutorial, which launches an MCP server from a command that you supply and lets Claude use its tools.

**Symptom: nothing appears after the first query.** This may not be a fault. Server initialization, Claude's processing and tool execution can delay the first response by up to 30 seconds. Leave the process running during this period; responses after the first are typically quicker.

**Symptom: an error message appears.**

| Message | What to do |
|---|---|
| `FileNotFoundError` | Make sure that the command itself, such as `uv` or `node`, is available. |
| `Connection closed` | Check the server path, then execute the server command directly to see whether it starts. |
| `Tool execution failed` | Verify that the environment variables the tool requires are set. |
| `Timeout error` | Consider raising `read_timeout_seconds` on the MCP `Client`. |

**Symptom: the server command does not work.** Remove the client from the picture first by running the server command alone. If you launched

```bash
uv run client.py uv --directory ./weather run weather.py
```

then try `uv --directory ./weather run weather.py` on its own. Should the relative path be the problem, switch to an absolute one such as `/Users/username/projects/weather`. Windows paths need forward slashes or escaped backslashes, and either form works:

```bash
uv run client.py uv --directory C:/projects/weather run weather.py
uv run client.py uv --directory C:\\projects\\weather run weather.py
```